**Removing the wait from a pair-programming tool**

Users of Priya's coding assistant complain about a spinner. Every so often the tool pauses to condense a long conversation with Claude, and the developer sits idle until it finishes. Priya wants the condensing to happen without anyone waiting on it.

Instant compaction, taught in the Claude Cookbook recipe "Session memory compaction" (January 2026), fits her goal. It uses background threading in Python to build the session memory, a structured summary of the conversation so far, which eliminates user wait time when compaction happens.

Instant compaction is one of two strategies in the recipe. The other is traditional compaction, and one of the recipe's learning objectives is choosing between traditional and instant based on the use case. For Priya, whose main complaint is the pause itself, the background-threaded version built on the Claude API and the Anthropic SDK addresses the symptom directly.